**The confirmation returned after a memory store is deleted**

After the Claude API deletes a memory store, the caller receives a small confirmation object. It contains a `type` field, a `memory_store_id` field, and an `id` field that is deprecated in favor of `memory_store_id`. This response to the beta request `DELETE /v1/memory_stores/{memory_store_id}` has the type name `BetaManagedAgentsDeletedMemoryStore`, and it tells the caller that the `memory_store` has been deleted.